A hospital group's recruiting department wants a tool that turns hiring managers' notes into job postings. The quickest route seems to be running it in the Claude API organization that already powers the clinical documentation tool, which has HIPAA readiness enabled.

Sharing that organization is the wrong choice. Anthropic enforces HIPAA readiness, its arrangement for handling protected health information, at the organization level. The enforcement therefore reaches the job-posting tool even though it has nothing to do with patients, and its requests might come back with a `400` error.

The developer should run the recruiting tool in a separate organization meant for workloads that do not require HIPAA readiness, and leave the HIPAA-enabled organization to the clinical tool.